A regional manager at a retail chain wants to compare staff feedback on Claude by department, and first wants to know whether a colleague has already pulled the results into a spreadsheet.

An organization admin can download an in-app survey's responses as a CSV file, and the Compliance API activity feed records each such download as `claude_survey_responses_exported`:

```
GET /v1/compliance/activities?activity_types[]=claude_survey_responses_exported
```

The file has one row per response. A row holds the member's email address; the groups, department and cost center they were invited through; the product they answered in; the submission time; and their answers. The department value is what the manager needs for the comparison. The email address is blank when it is no longer available, for example because the member left the organization, so some rows may not match anyone on a staff list.